The model ID `claude-opus-5-5` selects Claude Opus 5.5, released on September 22, 2026 for long-running agentic coding and knowledge work. Its context window holds 1M tokens, and its maximum output is 128k tokens. At launch it was offered on the Claude API, Claude in Amazon Bedrock, Claude Platform on AWS, Claude Models on Google Cloud (Google managed), and Claude in Microsoft Foundry.